Leaving `offline_access` out of a sign-in request limits what a later revocation can do. In signing in with Claude, currently in beta, a sign-in connection between the person and the app exists only when that scope was included. Without it, revoking the sign-in's access token affects only the token you sent. The revocation response reflects this with an empty `revoked_connection_ids`, which is the expected result in this case.